# Troubleshooting: 401 `authentication_error` with a linked customer's access token

**Applies to:** linked billing on the Claude API, part of Claude Platform OAuth (beta). Linked billing lets your OAuth app bill a customer's Claude organization for requests. A connection is the record that ties that organization to one of your user profiles.

**Symptom.** A request that authenticates with a customer's access token returns HTTP 401 with the type `authentication_error`.

**Meaning.** The token has stopped working, for one of three reasons: it expired, a refresh replaced it, or it was revoked.

**Fix.** Send the request again with the newest access token that you hold for the customer, or refresh the OAuth tokens.

**The message says "revoked". Did the customer disconnect?** Not necessarily. Each refresh also revokes the access token that came before it. The word "revoked" in `error.message` is therefore not enough evidence that the connection ended.

**When is a new link needed?** Link the customer again only in one of these cases:

- Their user profile shows as **Unlinked**.
- You hold no refresh token for them.
- The refresh returns `invalid_grant`.

**The errors alternate between 401 and 403.** That pattern can appear once a connection has ended. Any request that carries the ended connection's token can come back as a 401 `authentication_error` or as a 403 `user_profile_billing_not_authorized`. The two follow no fixed order, so handling code can't count on seeing one before the other, and it should expect either for the same token.